`{domain}.{action}` is the naming convention for Claude Managed Agents event types, seen in names like `session.status_idle` and `agent.tool_use`. It has one exception: the pair `event_start` and `event_delta`, which deliver live previews while the model is generating. These two are stream-only. The polling endpoint `GET /v1/sessions/{id}/events` never returns them, and they have no `id` or `processed_at` of their own. The only identifier on them is the `id` of the event they preview.